At-least-once, best-effort delivery describes what a destination (an OTLP endpoint configured to receive OpenTelemetry spans) can expect from the Claude API. The first half means repeats are possible: the same span can arrive more than once, and its trace ID together with its span ID identifies the copies to discard. The second half means losses are possible: a span can go missing before delivery, and the API has no way to send a lost span again.